Creating a second Analytics API key does not give an organization more throughput on the Claude Enterprise Analytics API. Two jobs with separate keys share one allowance, and spreading calls over different endpoints of the API doesn't add capacity either. By default, everything together may reach 60 requests per minute. This is an organization-level rate limit, and an organization that needs a higher one can ask its Anthropic account team about changing it.